An author who thinks a Model Context Protocol proposal (SEP) is ready to move from Draft to In-Review should not edit the file's `Status` field or swap the PR label directly. The request should go to the SEP's sponsor, the maintainer championing it, since only sponsors should modify those two markers. The division of roles is set out in SEP-1850, PR-Based SEP Workflow, a process proposal from 2025-11-20 that holds Final status and records the design as accepted.